**Questions about the static prompt across commerce-agents runtimes**

*What is the static text, and who produces it?*
In anthropics/commerce-agents, each role (shopping and merchant) has a `prompt.py` with `build_static_system(config, skills)`. From the config and installed skills it renders identity, the most-turns rules, the fence notice and the skill index, and the bytes do not change while a deployment lives.

*What stays out of it?*
Per-request material, which `build_dynamic_context(...)` in the same module renders inside the role's data fence. The merchant version takes store context, memory facts and time. The shopping version takes preferences, memory facts, cart, page, account block and time. A separate size cap applies to backend context blocks.

*When does the Messages API runtime build these pieces?*
In each role's `runtime-messages-api` `orchestrator.py`, the constructors `ShoppingAgent.__init__` and `MerchantAgent.__init__` create the static text and `_tools` a single time per process. `stream_turn` then adds the context message once per turn and runs `build_request_messages` once per model call.

*Does the tool list vary between requests?*
It does not. `build_tools` in `tools/registry.py` orders built-ins in a fixed sequence, with the merchant's `run_analysis` after them when enabled and the `load_skill` enum sorted. Extensions come next in their given order, then `web_search` if enabled. Every request carries every registered tool, and the executor judges each call on arrival to decide whether it can be served.

*How do the Agent SDK and hosted runtimes fit in?*
The Agent SDK runtimes pass the same static text, with `SKILL_TOOL_ADAPTER` added, and the same contracts; caching them is left to the SDK. The hosted manifests hold the text as `system.md`, and `scripts/check.py` compares that file with the builder.